**`WebFetch` input in the Python Agent SDK**

`WebFetch` is a built-in tool of the Claude Agent SDK for Python that retrieves content from a URL and runs a prompt on it. Its input has two strings, `url` and `prompt`, plus an optional integer named `offset`:

```python
{
    "url": str,  # The URL to fetch content from
    "prompt": str,  # The prompt to run on the fetched content
    "offset": int | None,  # Number of characters to skip from the start of the page
}
```

The `offset` value counts characters from the beginning of the page, and it requires Python Agent SDK 0.2.164 or later.